After a webhook reports that a Claude Managed Agents (beta) session is idle, the next step is to retrieve one event that explains why. Filter the event list to idle events, sort descending, and cap the result at one. On the CLI, the event-listing flags are:

```
--type session.status_idle --order desc --max-items 1
```

The underlying parameters are `types`, `order`, and `limit`. C# and Go capitalize them as `Types`, `Order`, and `Limit`, and curl writes the first one as `types[]`.